**Q: I tend to name helpers things like `f1(x)` while prototyping. For the Python functions that I let Claude call through the Claude API, I assume only the function name matters and the arguments can be called anything. Right?**

Both matter. A tool function, the Python function that runs when Claude decides it needs extra information, should use descriptive names: the function name and its parameter names should each clearly indicate their purpose.

Compare your `f1(x)` with this signature:

```python
def get_current_datetime(date_format="%Y-%m-%d %H:%M:%S"):
```

The name `get_current_datetime` states that the function returns the current date and time, and `date_format` states what the argument controls. Descriptive naming is one of three best practices for Claude tool functions, alongside validating inputs and providing meaningful error messages.